A SQL-writing assistant for data teams ships from one codebase to two places: the Claude API and Claude Platform on AWS. After the customers were divided into two groups, the developer has to work out how each deployment steers a call to the right group.

The mechanism differs by platform when traffic is separated by workspace for zero data retention (ZDR).

On the Claude API, a workload needs a credential for each workspace it uses, such as a service account's federated token. A service that handles both eligible and ineligible end customers therefore holds one credential for the ZDR workspace and another for the workspace with 30-day retention.

On Claude Platform on AWS, each request names its workspace instead. Claude Models on Google Cloud (Anthropic managed) works the same way. The assistant's Claude API deployment picks a credential per request, while its AWS deployment names a workspace per request.